Verification of alert email on self-hosted Claude Managed Agents has two parts. To confirm that the servers picked up the mail settings, search the startup log for `risk detection digest email: on`. To learn whether the SMTP server accepts a message, send a test to every recipient's address in turn. On Kubernetes, for example:

```bash
kubectl -n cma-server exec deployment/cma-server -- /usr/local/bin/cma-server check-mail \
  -config /etc/cma-server/config.yaml -to user@example.com
```

Names can differ under `earlierNames: true`. The command that reports acceptance is `check-mail`.